# Design note: classifying deployment run errors

Our monitor reads failed Managed Agents runs from the Claude API's beta endpoint `GET /v1/deployment_runs`. Every `error` object there has a `type` and a human-readable `message`. This Python function works on the parsed JSON and sorts errors into groups of our own naming.

```python
ARCHIVED_OR_DISABLED = {
    "environment_archived_error", "agent_archived_error",
    "vault_archived_error", "memory_store_archived_error",
    "workspace_archived_error", "organization_disabled_error",
}
GONE = {
    "environment_not_found_error", "vault_not_found_error",
    "file_not_found_error", "skill_not_found_error",
    "session_resource_not_found_error",
}

def classify(error):
    kind = error["type"]
    if kind in ARCHIVED_OR_DISABLED:
        return "archived_or_disabled"
    if kind in GONE:
        return "gone"
    if kind == "session_rate_limited_error":
        return "watch"
    if kind == "session_creation_rejected_error":
        return "rejected"
    return "read_message"
```

**Archived and missing stay apart.** The first set covers an archived environment, agent, vault, memory store or workspace, plus a disabled organization. The second covers things that no longer exist. In that set, the skill error concerns a skill that the deployment's agent references, and `session_resource_not_found_error` reports a vanished resource whose kind was not given.

**The two rejections get different handling.** After a rate-limit rejection the schedule goes on firing and a subsequent run may succeed, so the monitor only watches. The `session_creation_rejected_error` type signals a non-retryable validation error, so it has a group of its own.

**Everything else falls through to the message.** The last branch catches any type not listed above, including `unknown_error`, the fallback variant for unknown or unexpected failures. A client that doesn't recognize a new error type can match on `message` alone, which is how the monitor handles this group.